**Q: My understanding is that every Claude Developer Platform customer got Claude Sonnet 4's 1M token context on launch day. Correct?**

A: No, access on that platform was limited at first. When Anthropic announced the feature on August 12, 2025, long context support for Claude Sonnet 4 was in public beta on the Claude Developer Platform for customers with Tier 4 and custom rate limits. Long context here means the model's support for up to 1 million tokens of context. Anthropic said broader availability would roll out over the following weeks, so customers outside that group were not part of the initial beta on the Claude Developer Platform.